`dealname` is a HubSpot deal field that the `crm-autopilot` skill in Anthropic's Small Business plugin reads for two purposes. It displays the value to the user, and it runs a fuzzy match, an approximate comparison, between the value and the topic of an email or meeting. The skill also reads each deal's associated contacts, which tell it whether the participants in a recent email or meeting are on that deal.